To improve the overall relevance of what a retrieval-augmented generation (RAG) pipeline retrieves, a developer can run the same user question through two searches side by side and merge what they return. One search works on meaning through embeddings (semantic search), and the other looks for exact keyword matches (lexical search). The Claude Academy course "Claude with Amazon Bedrock" calls this parallel-then-merge design a hybrid search strategy.